**How to give a Claude Managed Agents agent only `bash` and `read`**

The prebuilt toolset `agent_toolset_20260401` bundles eight tools. To hand an agent only some of them, switch the default off and then opt in tool by tool.

**Step 1: write the `tools` array.** Set `enabled` to `false` in `default_config`, and add one `configs` entry with `enabled: true` for each tool you want.

```json
{
  "tools": [
    {
      "type": "agent_toolset_20260401",
      "default_config": { "enabled": false, "permission_policy": { "type": "auto" } },
      "configs": [
        { "name": "bash", "enabled": true },
        { "name": "read", "enabled": true }
      ]
    }
  ]
}
```

**Step 2: confirm that the policy suits both tools.** The default above is `auto`, under which the server evaluates each call. A shell command that the server considers safe executes before a person can see it, and its effects may be irreversible. If someone must review commands first, give the `bash` entry `"permission_policy": { "type": "always_ask" }`.

**Step 3: know what a call to an excluded tool looks like.** Should the agent name a tool that is not enabled, such as `write` in this setup, the server refuses it outright. The event shows `evaluated_permission: "deny"` and has no `evaluation` object, because no policy was consulted.

**Step 4: tell that refusal apart from a risk decision.** A call to an enabled tool can be denied too. If `auto` rates a `bash` command as high-risk, the event again has a top-level `"deny"`, but this time it includes `"evaluation": {"type": "auto", "evaluated_permission": {"type": "deny", "reason_code": "high_risk"}}`. The presence of that object shows that the tool was available and the particular call was judged.